Lena's shipping-rate function runs fine, but she has been pasting its output into the conversation as ordinary text, with nothing linking it to the call Claude asked for.

The Claude Cookbook "Tool evaluation" notebook (published September 10, 2025; Python SDK, `claude-sonnet-4-6`) shows the shape to use. It first picks out the request, taking the first content block whose type is `tool_use`:

```python
tool_use = next(block for block in response.content if block.type == "tool_use")
```

The output then goes back in a message with the `user` role, holding a `tool_result` block that carries the request's ID:

```python
messages.append({
    "role": "user",
    "content": [{
        "type": "tool_result",
        "tool_use_id": tool_use.id,
        "content": tool_result,
    }],
})
```

Here `tool_result` is whatever Lena's function returned. Because `next(...)` yields a single block, the notebook's loop handles only the first `tool_use` block of each response.